Among the six legal and compliance flags in the `brand-review` skill of Anthropic's Marketing plugin are regulatory language, testimonial issues and copyright concerns. Regulatory language means content that may need compliance review, with financial services and healthcare given as examples. Testimonial issues are quotes or endorsements that lack attribution or disclosure. Copyright concerns cover content that appears to be closely paraphrased from other sources.